**Startup error: unrecognized `input_tagging` key**

A Claude apps gateway may exit at startup with this message after its `gateway.yaml` is edited:

```
Unrecognized key(s) in object: 'input_tagging'
```

The message appears when the gateway server runs a Claude Code version that doesn't have the key. Moving the server to v2.1.316 or newer adds support for `input_tagging`, the setting inside a Bedrock upstream's `guardrail` block that adds input tags for an Amazon Bedrock guardrail.